Lock-key limits are Zoom's restrictions on concurrent operations against user resources, according to the rate-limits reference in the Zoom Plugin, a partner-built Claude plugin. Only 1 concurrent DELETE is allowed on the same userId. A POST to `/v2/users` blocks GET, PATCH, PUT and DELETE until it completes. The reference shows this error response:

```json
{
  "code": 429,
  "message": "Too many concurrent requests. A request to disassociate this user has already been made."
}
```